The Video SDK token in the Zoom plugin's Unity Video SDK skill is short-lived and is generated by the backend. Token generation is step one of the skill's five-step implementation path, ahead of Unity initializing wrapper objects and joining a session. Because the backend does this work, the skill lists a backend token endpoint among its prerequisites. The Zoom plugin is a partner-built Claude plugin in the anthropics/knowledge-work-plugins GitHub repository.